**Going by the names, `anthropic-efs-review-responses` only touches responses and `anthropic-efs-review-cases` only touches cases. Right?**

No, the two hold identical grants. They are source identities (session labels that name a job) on `anthropic-efs-${RoleDigest}-review`, the review role for a customer-held Amazon S3 bucket in Claude Platform's Enterprise Frontier Safeguards (EFS). A session under either one can write, read and list review cases, read and list the customer's responses, and write summaries and notices. Neither can delete anything.

The grants match because those S3 statements name neither identity. They exclude the role's third identity, the one used for removal:

```yaml
StringNotEquals:
  aws:SourceIdentity: anthropic-efs-review-removal
```

Both the cases identity and the responses identity pass that test, so the same statements apply to each.